Retrying is one response to a missing summary on a Claude API message thread, but it can repeat the failure. Each resend under beta threshold compaction (the `compact_20260112` edit) triggers a fresh summary call, and a request that includes `tools` is one example where that call might fail a second time. Retrying is the weaker choice when safeguards blocked the summary, which the response signals with a `stop_reason` of `"refusal"`. Then it is better to omit `thread` and send everything, or to supply a summary you wrote if no async tool call is running.